**Q: Surely the formula injection step in the corporate-legal integration-management skill is a nice-to-have that can be skipped?**

The skill rejects that view in plain words: "This is not optional." The integration-management skill in Anthropic's corporate-legal plugin requires Claude to neutralize formula injection, meaning cell text that a spreadsheet would interpret as a formula, before writing Excel, Sheets or CSV output. Its stated reason is that a spreadsheet which triggers a macro or exfiltrates data via DDE when the user opens it in Excel is a supply-chain attack on that user. The defense is a single-quote prefix on cells holding text from a document, a tool result or a user paste, plus RFC 4180 quoting in CSV.